**Q: I clicked "Always allow" on a bunch of sites over the past few weeks with Claude in Chrome, and I've lost track. Can I see the list and take some back?**

You can do both on the Permissions page of the Claude in Chrome extension settings. That page lets you:

- Review which sites have "always allow" status, listed under **Your approved sites**
- Revoke permissions for specific websites
- See your permission history

Open it by clicking the Claude extension icon, then the three dots in the upper right corner of the side panel, then "Extension settings." Because Claude may take unintended actions across a website that has "always allow" status, revoke it for any site you don't completely trust.